**Why a Console sign-in to Claude Code fails with a message about API keys**

A developer signing in to Claude Code may get this message:

```
This organization doesn't allow signing in without an API key. Use an API key, or ask an admin.
```

It can appear when the developer's Claude Console organization has turned off sign-ins without an API key and the developer picked **Sign in with your Console account**, the keyless option. The message does not always show, but that sign-in fails either way. To get in, the developer using VS Code takes the option that creates an API key, and at the `/login` prompt the developer selects **Create an API key**.